**Newbie question. In the client assertion for Claude Platform OAuth, is `sub` supposed to be the customer I'm connecting?**

No, `sub` names your own back end. In Claude Platform OAuth (beta), the client assertion is a JWT from your identity provider that authenticates your app, and its `sub` claim is your back end's subject, for example `workload:prod:claude-integration-backend`. If your app's client authentication settings include a subject pattern, `sub` must match it.

That pattern deserves care. `auth.claude.com` accepts any JWT from your identity provider that matches the app's subject pattern and claim conditions, so a broad pattern lets more JWTs authenticate as your app. Narrowing the pattern and the claim conditions reduces that set. The customer is identified elsewhere, by `user_profile_id` in the authorization request.